A high school librarian, Raúl, has one free planning period on Thursday and wants to get ready to help coworkers learn about AI. He also keeps a folder of credentials for his annual review, so he has two questions before starting anything: will it fit in the time he has, and will he get something to add to the folder?

For AI Fluency for pK-12 Train the Trainer, a course on Claude Academy that prepares pK–12 educators to train their colleagues, the listed length is 45 minutes. A free period of that length covers it. The second answer is no: this course does not award a completion badge. Raúl should take it for the preparation and the workshop kit, and should not expect a badge when he finishes.